The GrowSurf plugin for Claude, which works with GrowSurf referral and affiliate programs, includes three snippet tools and one screenshot tool. On the Claude marketplace listing they appear under these names:

```
growsurf_api_library_snippets
growsurf_client_snippets
growsurf_embeddable_element_snippet
growsurf_capture_referral_flow_screenshots
```

The snippet tools are named for API libraries, clients and embeddable elements, and the fourth is named for capturing screenshots of a referral flow.